A platform engineer, Renaud, needs his company's Claude app to accept a Google key file that names two internal servers, one on an unusual port. He knows where the allow list goes but not how to spell the entries.

The list is `CLAUDE_CODE_GOOGLE_CREDENTIAL_HOSTS`, set in the `env` of the Claude Code managed settings on the device. It matters for Claude Desktop 18.57950.2 and later on 3P with Google Cloud's Agent Platform (formerly Vertex AI), which otherwise refuse such files. Several hosts are separated with commas, and a port other than 443 is written as `host:port`. With made-up hosts, the value reads:

```
token.example.com,iam.example.com:8443
```

For a `universe_domain` other than `googleapis.com`, the entry is `sts.` followed by the domain, so `example.net` becomes `sts.example.net`. New managed settings can replace Claude Desktop's policy, including the sandbox, so Renaud should follow the procedure "Add a key to Claude Code managed settings".